**Q: Does an interrupted subagent in Claude Managed Agents still report back to the agent that delegated to it? I'm counting on that to keep things moving.**

It doesn't. A child thread normally sends the primary thread's agent a report when its turn ends, but a child stopped with `user.interrupt` skips that report. If the primary thread's agent (the one doing the delegating) is waiting on that child, it begins no new turn on its own.

Something else has to reach it first. A `user.message` from your client will do, and so will a report from a different thread. In practice, if the interrupted subagent was the only one at work, plan to follow the interrupt with a `user.message` telling the delegating agent how to continue. This behavior belongs to the Managed Agents beta, header `managed-agents-2026-04-01`.